**Safety Case and Transcript storage**

**Safety Case and Transcript storage** is a Claude Console setting in Enterprise Frontier Safeguards (beta) that sets the bucket for Transcripts and Safety Cases. These aren't sealed, so your team can read them. The bucket can be the same Google Cloud Storage bucket used for Sealed Safety Data. The Admin API equivalent is `inference_data_privacy.transcripts_storage`, set to type `external` with the same External Storage `id` (Anthropic's record of the bucket). Send it in the same workspace update request that attaches the bucket through `inference_data_privacy.safeguards_storage`.